**Download, review and edit before uploading**

Two preparation steps precede any upload: downloading a ZIP file, then reviewing its contents thoroughly and adjusting them to suit the workflow where they will be used. This sequence applies in Claude.ai to an individual user and equally to an Organization Owner on a Team or Enterprise plan. The ZIP file in question is the one for prior-auth-review-skill, which holds the Prior Auth Review sample skill for prior authorization requests.